Launch day is close for Omar, who built a recipe app on Netlify. Three jobs remain: make his API responses cacheable with a way to clear them, publish the site from the command line with its settings in place, and send the app's AI calls through the platform.

The Netlify Skills plugin for Claude Code lists an example prompt for each of these on its marketplace page:

- "Set up caching headers and CDN purging for my API routes"
- "Deploy my site with the Netlify CLI and set up environment variables"
- "Route AI requests through the Netlify AI Gateway"

These line up with areas the plugin's skill references cover: caching, CLI and deployment, and AI Gateway. With Netlify Skills installed, Omar types each request to Claude in his project, and the relevant skill is loaded on demand.